The `cold-start-interview` skill in Anthropic's product-legal plugin (repository anthropics/claude-for-legal) lists more than regulator referral services for non-lawyer users who lack regular attorney access. For small businesses looking for a lawyer, it says local law school clinics and, in the US, SCORE mentors can point them in the right direction. For individuals, it mentions legal aid organizations, which cover many practice areas.